**Q: A reviewer blocked my pull request because it reads `message._request_id` on a Claude response. They say a leading underscore means private, so we can't use it. Are they right?**

Not in this case. The underscore suggests an internal attribute, but in the Anthropic Python SDK `_request_id` is a public property of response objects. Your application code can read it directly:

```python
message = client.messages.create(
    model="claude-opus-5-6",
    max_tokens=1024,
    messages=[{"role": "user", "content": "Hello"}],
)
print(message._request_id)
```

Here `client` is an `anthropic.Anthropic()` instance. The property holds the value of the `request-id` response header, and it is the ID to log when you report a failed Claude API call to Anthropic. A short code comment saying that it is public can save the next reviewer the same question.